Porting a streaming Claude agent between languages means changing where streaming is requested, because the SDKs do not share one mechanism for the beta tool runner. In Go the request happens at construction, through `NewToolRunnerStreaming` followed by `AllStreaming(ctx)`. Ruby, Java and C# ask an existing runner for streams, using `each_streaming`, `streaming()` and `Streaming()` respectively. TypeScript and Python put it among the request parameters, written `stream: true` in the former and `stream=True` in the latter.